A team that builds a coding assistant on Claude Managed Agents, now in beta, may be tempted to label it after one of Anthropic's own products. The branding guidelines rule this out, and they say that a partner's product should not appear to be an Anthropic product. Four names are listed as not allowed: "Claude Code", "Claude Code Agent", "Claude Cowork" and "Claude Cowork Agent".